A translation agency's dashboard marks a multi-stage job "done" whenever the job stops moving. Project managers then discover that some of those jobs were only paused partway through.

Claude Managed Agents (beta) distinguishes the two states on the session's stream when the agent has dynamic workflows turned on. `workflow_run.status_idle` means that the workflow run was paused, for example at the session's budget. `workflow_run.status_ended` means that the run ended. Both include `workflow_run_id`.

The dashboard should show "paused" on the idle event and close the job only on the ended event. The ended event also includes `result`, whose `type` says how the run ended (`Result` and `Type` in C# and Go), so that field decides the final label. A pause after an interrupt might not send `workflow_run.status_idle`, so the absence of that event doesn't prove that the run is still active.